While a Slack guest is present in a channel, Claude's conduct there is governed by a dedicated Claude Tag setting with three options: `allow`, `channel_only` and `restrict`. In Terraform, each option is a nested attribute of that setting. Its name is `guest_policy`, and the Anthropic provider (`anthropics/anthropic`) reports it for each channel in the `settings` of the `anthropic_beta_claude_tag_slack_channels` data source.